**Q: Which tripwire tests already exist in anthropic-sdk-python? I'd like one to model mine on.**

A tripwire test compares a hand-written list with the generated type it was derived from and fails when the spec changes one without the other. The repository's CLAUDE.md lists these existing ones:

- `test_message_delta_fields_are_all_accumulated`, in a stable and a beta version
- `test_tracks_tool_input_type_alias_is_up_to_date`, also in a stable and a beta version
- `test_binary_media_types_track_generated_api_types`

The second is a useful model for the failure message, since the guide cites it as a test that names the hand-written code to update.